Spy Brands, the competitor ad library in QuickDesign, is curated and does not try to cover every brand. Searching for a brand that has not been indexed yet gives back an empty array:

```bash
quickdesign spy brands --search "<X>"
# []
```

In QuickDesign CLI releases before v0.6.0, that empty result was the end of the road. There is now a way to add the missing brand, the `quickdesign spy add` command, which the QuickDesign skill says to use carefully.